Different repositories in one organization do not have to be reviewed at the same level. An admin can set one to Quick, leave another on the default of Standard, and put a third on Deep. The choice is made in the Review level menu within each repository's settings for Code Review, the feature Anthropic made generally available to Claude Team and Enterprise organizations and described as "tunable."